# Decision Guide: Should an Internal Agent Become a Product?

The fifth rule in "The Claude Code guide for startups" (August 20, 2026) is "Prototype, dogfood, productionize." It rests on a flywheel: building with AI helps startups create disruptive products with AI. The questions below follow the sequence that the guide says its interviews turned up repeatedly.

**Does a prototype exist?** If not, the pattern begins by building an internal agent with Claude Code. The guide argues that this kind of work also teaches something. As developers advance their agentic coding practices, they gain a stronger grasp of the model's capabilities and insight into how harness design evolves at the frontier, and they can use that in their own agents and products.

**Has the team used it?** The second stage is dogfooding, which means using the agent internally before customers see it.

**How did people respond?** Promotion is conditional. In the reported pattern, an agent moves to a customer-facing product depending on the response it received internally.

**What will the product version run on?** The guide says promoted agents often use the Claude API, the SDK, or Claude Managed Agents. It gives no criteria for choosing among the three.

**Does Claude Code still have a role once agents are in the product?** It does at the database company ClickHouse. Co-founder and CTO Alexey Milovidov said the company built its own AI agents that teams interact with directly, including one in the SQL console and an AI SRE (site reliability engineer), and that it uses Claude Code to build and iterate on them. "The tooling that powers our customers' AI experiences is, in part, built with AI," he said.